**Deprecated sampling types in MCP 2026-07-28**

`SamplingMessage`, `SamplingMessageContentBlock`, `ToolChoice`, `ToolResultContent` and `ToolUseContent` are types in the Model Context Protocol (MCP) schema, grouped under the `sampling/createMessage` method. All five carry a deprecation mark as of protocol version 2026-07-28, under SEP-2577. Deprecation has not removed them: each one remains in the specification for at least twelve months. MCP's deprecated features registry is the place to check their status.